**What is the Paycor WISE Assistant thing I saw in the Claude marketplace?**

Paycor WISE Assistant is a plugin listed in the Claude marketplace, and it connects Claude to Paycor's workforce intelligence experience. WISE Assistant itself is Paycor's AI-powered assistant. According to the listing, it helps users with three kinds of work: completing Paycor workflow tasks, finding workforce insights, and answering HR and payroll questions. The listing summarizes the plugin's purpose in one line: "Bring the intelligence of Paycor WISE Assistant into Claude." It is offered through an "Add to Claude" link on the marketplace page.